**Preserving a cache requires having one**

The benefit of adding instructions late in a Claude API conversation, instead of editing the top-level `system` field, is that the cached prefix survives. That benefit is zero if nothing was cached. A `role: "system"` message placed in `messages` does not write a cache entry, so the request has to opt in separately, either through top-level automatic caching or through an explicit breakpoint on a content block. Both are expressed with `cache_control`, which must be present for mid-conversation system messages to protect any prompt caching savings.